Getting a single reply from Claude in Python takes a model name, a `max_tokens` value and a list of messages. A greeting becomes a dictionary with `"role": "user"` and a `"content"` string, placed in the `messages` list. All three values go to the Messages API through `anthropic.Anthropic().messages.create`, here with the model `claude-opus-5-6`:

```python
message = anthropic.Anthropic().messages.create(
    model="claude-opus-5-6",
    max_tokens=1024,
    messages=[{"role": "user", "content": "Hello, Claude"}],
)
```